**Q: I want to call my plugin "My_Plugin". I assume validate-plugins doesn't care about names as long as they're unique?**

It does care, and that name would be rejected. In the `validate-plugins` action from anthropics/claude-plugins-community, a CI check for Claude plugin marketplaces, invariant I11 requires `name` to match this pattern:

```
^[a-z0-9][a-z0-9-]{1,63}$
```

The pattern allows only lowercase letters, digits and hyphens, and the first character cannot be a hyphen, so both the capitals and the underscore in "My_Plugin" break it. A separate rule, invariant I10, forbids hidden Unicode in both `name` and `description`. That covers zero-width characters, the BOM (byte order mark) and bidi (bidirectional text) controls.